A mapping startup's agent writes data-cleanup scripts that run on a machine where a Claude API access token is readable, and the team cannot move it this quarter. Deleting a map layer is supposed to need a cartographer's consent.

In the TypeScript reference custom tool loop for Claude Managed Agents, the first processed `user.tool_confirmation` event decides a call, whoever sent it. A script able to use an API key, a Claude API access token or a self-hosted worker's cloud credentials can therefore approve its own call. The preferred fix is to keep those credentials out of reach.

When that is impossible, stop treating the event alone as proof. Record the user's answer before sending the confirmation. Then run a call whose `evaluated_permission` is `ask` only if that record allows it. An approval sent by a script has no matching record, so the delete tool does not run.